Live conversations, interruptions, approvals and stopping are the subjects of five tool names: `get_live_conversation`, `get_live_conversation_event`, `respond_to_interruption`, `list_approval_keys` and `stop_conversation`. They belong to an integration in which Claude seeks the user's consent ahead of any step by Clio's legal AI agent, Vincent, that requires approval. That integration is the Clio plugin in the Claude marketplace.